# Support checklist: Design or Slides is missing or incomplete in Claude Desktop on 3P

Design and Slides let users of Claude Desktop on third-party (3P) get designs and slide decks from Claude. These are questions to ask when a user reports that something is absent.

**Is the feature on for this user's group?** In the Enterprise Admin Console, look at **Organization settings > Desktop 3P > Capabilities**. **Design** and **Slides** show up under the **Artifacts** switch once it is on, and **Save changes** must be clicked afterward. Then look at the group's permission policy, which carries the same switches and overrides the organization's settings for that group.

**Is the problem limited to Code sessions?** `/design` and `/slides` work in Code from version 20.3155.0, in sessions that run on the user's computer, where the result opens beside the session. Earlier versions have no design or deck tools in Code at all. The tools are also unavailable over SSH, in WSL, and in sessions started through a launcher. From 20.3155.0, the keys `artifactsEnabled`, `artifactsDesignEnabled` and `artifactsSlidesEnabled` determine availability in Code as well.

**Do live artifacts work while Design doesn't?** That is no contradiction. Live artifacts, the interactive pages that Claude saves on the device, follow their own keys regardless of `artifactsEnabled`, in Code sessions too. `artifactsEnabled` concerns only Design and Slides artifacts.

**Is a host blocked?** Only two kinds of host need to be allowed: the plugin marketplace, when the organization provides design systems (brand and style templates), and the video sites, when users play videos on slides. With `disableNonessentialServices` on, Design and Slides run without videos.